**Code review question: a PR lowers Claude's effort setting, and its evidence is "all twelve transcripts I read look fine." Approve?**

Not on that evidence. A decision to cut Claude's effort for cost savings has to rest on aggregate non-inferiority across multiple eval runs: the overall score at the lower effort, taken over several runs, holds up against the score at the current effort. Reading individual cases never settles it. At lowered effort the failing cases change from run to run instead of staying fixed, so a transcript that looks fine today may fail next time, and one that failed may pass. Ask the author to run the eval several times at both effort levels and to post the aggregate comparison.